As a case develops, counsel's theory and posture change, and the Litigation Counsel Plugin (`litigation-legal` in anthropics/claude-for-legal) lets them revise those notes by hand in one per-matter file. Two commands also touch that file: `/matter-intake` creates its content when the matter is first taken in, and `/matter-close` adds to the end of it. The file is `matter.md`, found in the matter's folder under `matters/`.